A developer launching a scheduling app has a blank web page and no idea what should come first or last. The `content-creation` skill in Anthropic's marketing plugin (GitHub repository anthropics/knowledge-work-plugins) sets out a landing page in seven parts. The headline states the primary benefit in under 10 words, and a subheadline elaborates with supporting context. The hero section combines those two with the primary call to action (CTA) and a supporting image or video. Next come 3-4 benefit-driven value propositions with icons or images. Social proof follows, meaning testimonials, logos, stats or case study snippets. Objection handling takes the form of an FAQ or trust signals. The final CTA repeats the primary call to action, so her closing button asks for the same thing as the opening one.